Creating a Zoom meeting under Server-to-Server (S2S) OAuth comes with a rule from the Zoom plugin's `build-zoom-rest-api-app` skill: the host must be named in the path by an explicit user ID or email, and `me` must not stand in for it. The call is a POST that sends a bearer access token and declares a JSON body:

```
POST https://api.zoom.us/v2/users/HOST_USER_ID/meetings
Authorization: Bearer ACCESS_TOKEN
Content-Type: application/json
```

`HOST_USER_ID` marks where the host's ID or email goes in this Zoom REST API create-meeting endpoint.